A support technician at a design agency is reviewing a late-August 2026 update to Claude Desktop before noting it in the team's software log. She wants to know whether anyone needed retraining, and which command-line coding tool version came with the app.

The release in question is Claude Desktop v1.40609.1, dated 2026-08-30. Its one listed change was an update of the bundled Claude Code CLI, the command-line version of Claude Code that ships with the desktop app, to version 2.1.255. The Code, Cowork and third-party (3P) deployment areas each reported no user-facing changes in that release. Her log entry can therefore read: Claude Desktop v1.40609.1, 2026-08-30, bundled Claude Code CLI 2.1.255, nothing else changed for users.